**I'm brand new to Zoom development and trying to get an iPhone app going with the Video SDK. I keep seeing a key and a secret mentioned. Where do I actually get those?**

Both come from the same place. The Video SDK iOS reference in the partner-built Zoom plugin for Claude (in Anthropic's knowledge-work-plugins repository) gives the path as Zoom Marketplace -> Video SDK app -> App Credentials. There you will find the values for `ZOOM_VIDEO_SDK_KEY` and `ZOOM_VIDEO_SDK_SECRET`. The reference marks `ZOOM_VIDEO_SDK_KEY` as required and describes its use as "Video SDK app credential pair". The secret is required too, with the condition that it is for the server only.